Before letting an assistant write new scripts into a project folder, a cautious hobbyist programmer wants to know what it is permitted to use while doing so. Does the list include web search, or only work with files?

For the action-creator skill in Anthropic's Email Agent Demo (claude-agent-sdk-demos repository), the answer sits in the frontmatter, the block of metadata at the top of the skill's `SKILL.md` file. One line there names the allowed tools:

```
allowed-tools: Write, Edit, Read, Glob
```

The list has four entries: Write, Edit, Read and Glob. Web search is not among them. The skill's job is to produce TypeScript action template files in `agent/custom_scripts/actions/`, which define one-click email operations that a user runs from the chat interface.